**New and existing threads after adding the PagerDuty connector**

The PagerDuty connector in Claude Tag behaves differently depending on when a thread began. New threads pick up the connector on their own, provided they are in a channel where it is on. A thread that already existed when the connector was added needs a prompt: someone has to ask Claude to use the service by name, in this case PagerDuty.